# Which channel of the MCP Transports Working Group fits your need

The Model Context Protocol (MCP) Transports Working Group (WG) handles transport bindings and transport-adjacent protocol architecture. It keeps different kinds of information in different places, and this guide matches a need to a place.

| Your need | Where to go |
| - | - |
| Attend the group's regular weekly meeting | meet.modelcontextprotocol.io, which lists the current time and joining details |
| Discuss a topic asynchronously | `#transports-wg` on the MCP Discord (discord.gg/modelcontextprotocol) |
| See what the group is working on now | Open pull requests in `modelcontextprotocol/transports-wg` and its `roadmaps/` directory |
| Check who the current WG Members are | The roster in the Members section of `GOVERNANCE.md` in the same repository |

**Meeting or Discord.** Choose the weekly meeting if its listed time suits you. Choose the Discord channel when you want to take part in a topic without being present at a set hour.

**Pull requests or roadmaps.** Both are named as the home of active work items, so a complete picture of current work needs a look at each.

**If you work on an official MCP SDK.** Those active work items deserve your attention, because official SDKs implement transport changes. One of the WG's success criteria is that any transport change affecting official SDKs is coordinated with the SDK Working Group and has clear implementation guidance. The two groups coordinate on feasibility, reference implementations and rollout sequencing.